**What comes back after stopping a work item**

After a caller asks the Claude API to stop a work item in a self-hosted environment, the response carries the work resource itself, the object that stands for a unit of work in that environment. Code that handles the result of the beta Stop Work endpoint (`POST /v1/environments/{environment_id}/work/{work_id}/stop`) should expect this resource. Its type name is `BetaSelfHostedWork`.